**Why picking Fable in `/advisor` can save nothing**

A Claude Code user opens `/advisor`, the picker for the model behind the server-side advisor tool, and selects Fable, but the choice isn't stored. This happens on accounts that require the usage-credits consent when the user hasn't yet accepted it. Claude Code responds with a message naming the command to run first, which is `/model fable`. Accept the consent there, then return to `/advisor` and choose Fable. Bear in mind that the advisor itself is deprecated, with shutoff starting in January 2027.